Which object does a setting belong to? In the basic Go flow for Claude Managed Agents, the environment, the title and the async tools switch are supplied when a session starts, as `EnvironmentID`, `Title` and `AsyncTools` in `anthropic.BetaSessionNewParams`. The permission policy, such as `auto` (Go SDK 1.72.0 or later), and the on/off state of the two web tools are defined earlier, on the reusable agent. They sit in the toolset inside the `Tools` field of `anthropic.BetaAgentNewParams`. Tools can be replaced for one session with the `agent_with_overrides` form of `agent`.